While refactoring a large Java codebase, Noor wants a separate assistant that hunts for dead code with its own rules, its own model, and its own set of tools, then reports back briefly. Her workaround so far has been flipping Claude Code into an "auditor" persona and flipping it back.

That persona is an output style, which changes Claude's role and format for every response in the session. A helper with its own instructions, model, and tools for a focused task is a subagent.

A subagent in Claude Code runs in a separate context with its own system prompt and returns a summary to the conversation. Noor defines the dead-code auditor as a subagent and puts its rules in its own instructions. Her output style won't change how it responds, since styles reach only the main conversation and forks of it.